"Was it left out, or was it sent empty?" A developer of a plant-care reminder service keeps asking this while checking Claude API responses in tests, because his helper treats both cases alike.

The Anthropic Java SDK separates them. A response property's raw JSON value is reachable through a method with the property's name prefixed by an underscore. For the message ID that method is `_id()`, and it returns a `JsonField<String>` from the `com.anthropic.core` package.

```java
import com.anthropic.core.JsonField;

JsonField<String> id = client.messages().create(params)._id();

if (id.isMissing()) {
    System.out.println("id was not in the JSON");
} else if (id.isNull()) {
    System.out.println("id was literal null");
} else {
    System.out.println("id has a value");
}
```

`isMissing()` is true when the JSON response doesn't contain the property at all. `isNull()` is true when the property is present and was set to literal `null`. The test helper can now report each outcome separately.